**Q: Which regulations does Anthropic flag for life sciences AI adoption?**

Anthropic's Enterprise AI Transformation Guide for Life Sciences names four frameworks: GxP, 21 CFR Part 11, FDA guidance, and the EU AI Act. The guide says that frameworks like these demand rigorous compliance, so the four are given as examples and not as a complete list. They appear in the guide's explanation of why life sciences organizations feel less ready for AI than their plans would suggest, alongside fragmented data, scientists' questions about rigor, and the dependence of patient safety and scientific integrity on getting AI right.